An app operator who removes an abusive user may be surprised to see the same person sign in with Claude (beta) again after an unlink. Ending the sign-in connection, which is the lasting link to the person's Claude account, puts no block in place. Keeping the person out is a job for the app's own code, and it works through a value in the ID token claims that stays the same across an unlink: the user's `sub`.